The EMU is the unit in which PowerPoint's OOXML file format expresses positions and sizes. The unit conversion table in the PowerPoint XML reference of the pitch-deck skill, which belongs to the Pitch Agent plugin in the anthropics/financial-services repository, gives 914400 EMUs for 1 inch and 360000 EMUs for 1 centimeter. Offsets and extents in slide XML are written in this unit:

```xml
<a:off x="500000" y="4500000"/>
<a:ext cx="5000000" cy="0"/>
```

Dividing such a value by 914400 gives its length in inches, and dividing it by 360000 gives centimeters.